**`"type": "enabled"` with `budget_tokens` on older Claude models**

`"type": "enabled"` is the `thinking` setting that switches on extended thinking for Claude models older than Opus 4.6 and Sonnet 4.6. In the Messages API it is paired with `budget_tokens`, the thinking budget. That number has a minimum of 1024 and must be less than the request's `max_tokens`. The fragment below uses the minimum:

```json
"max_tokens": 16000,
"thinking": {"type": "enabled", "budget_tokens": 1024}
```